One student on a debate-practice site gets a refusal, a backup model steps in, and suddenly every other student's session is on the backup too. The PHP backend had created a single tracking object and shared it across all of its Claude calls.

That object is `BetaFallbackState`, part of the PHP SDK's client-side fallback middleware (beta), `RefusalFallbackMiddleware`, which retries refused requests on models the developer lists. The state holds the position of the list entry that took over, so all requests sharing it start there.

The recommended scope is one state for each conversation: call `new BetaFallbackState()` per debate session and pass it with the `fallbackState` request option. A wider scope is also valid when a group of requests should move together, such as all rounds of one tournament match. PHP can also take a state through the middleware constructor's `state`.